**We have Ruby, Go and Rust services all touching the same Managed Agents agents. How does each one blank out a description?**

Each passes its SDK's form of `null` in the update. In Claude Managed Agents (beta), `name`, `description`, `system` and `model` are overwritten with whatever value you send, and `null` clears `description` or `system`. The spellings are:

| SDK | Null value |
| --- | --- |
| Python | `None` |
| Ruby | `nil` |
| Java | `Optional.empty()` |
| Go | `param.Null[string]()` |
| Rust | `Nullable::Null` |

Field names differ slightly too: Go uses `Description` and `System`, and Ruby calls the system prompt field `system_`. Clearing doesn't extend to `name` or `model`. Every agent needs both, so you can replace them with new values but never empty them.